The CrowdStrike Falcon Foundry plugin's listing in the Claude marketplace shows how to use it with this example prompt: "Create a Falcon Foundry app with an Okta API integration. Share its listUsers endpoint with Falcon Fusion SOAR. Create a workflow to list users on demand, and a UI extension that displays the results." The user supplies a description like this, and Claude builds the app from it.